**Decision guide: moving a Claude conversation to another account or platform**

**Is preserved thinking available at the destination?** Preserved thinking, which determines whether a Claude model can use a thinking block sent back from an earlier turn, is stable on the Claude API, Amazon Bedrock, Amazon Bedrock (bedrock-runtime), Claude Platform on AWS, Claude Models on Google Cloud in both its Anthropic managed and Google managed forms, and Microsoft Foundry.

**What should you send after the move?** The full history. A change of account or cloud platform is handled the way a model switch is.

**Which model wrote the thinking blocks?** Blocks from six models work only in the account that produced them or in a linked account:

* Claude Fable 5.2
* Claude Mythos 5.2
* Claude Opus 5.6
* Claude Sonnet 5.6
* Claude Sonnet 5.5
* Claude Haiku 5.5

If the destination is any other account, expect the API to drop those blocks. They aren't billed, and the drop doesn't make the request fail.

**Is the destination the same account?** The definition of your account depends on the platform, so settle the question for the specific platform you use.

**Is the originating account in good standing?** If it isn't, the API can drop blocks that came from it.

**Which tool is running the conversation?** In Claude Code and the Claude Agent SDK, a conversation from another organization can get a 403 error. That outcome is different from the account-related drop of thinking blocks, which lets the request proceed.